**Keeping text and tool calls while shedding reasoning, in Python**

After threshold compaction (beta, Claude Messages API) writes a summary, an app may carry the last three messages forward. Their text and tool blocks should stay exactly as they were, the assistant's reasoning blocks should go, and an assistant turn left with nothing should disappear. Two list comprehensions in Python do this. The first rebuilds assistant messages without `thinking` or `redacted_thinking` blocks, and the second keeps only messages where `message["content"]` is non-empty.

```python
preserved_messages = [
    {
        **message,
        "content": [
            block
            for block in message["content"]
            if block.type not in ("thinking", "redacted_thinking")
        ],
    }
    if message["role"] == "assistant"
    else message
    for message in messages[-3:]
]
preserved_messages = [
    message for message in preserved_messages if message["content"]
]
```